Uptycs delivers a Claude-powered AI security assistant, according to its entry in Anthropic's Powered by Claude directory of businesses that use Claude. The listing says the Uptycs platform unifies CNAPP and XDR through a centralized security data lake, which enables natural conversation-driven investigations. Uptycs is filed under two categories, Cybersecurity and Data and analytics.